The `project_id` filter on `/v1/organizations/analytics/projects`, the Claude Enterprise Analytics API endpoint for the new projects experience, accepts `chan_` IDs only. The endpoint takes the same query parameters as the classic project usage endpoint. Its rows carry `distinct_session_count` where classic rows have `distinct_conversation_count`. Each row also includes `project_status`, which is `active` or `archived`, or `null` for a deleted project. `project_name` is `null` when a project is private, deleted, or has no name.